**Before copying reference code into a shared app**

Authentication and a separate directory per user are work that a developer must do when several people share an application in which Claude saves files between sessions. Both belong in the tool handlers, the code that carries out Claude's file commands. Reference implementations will not supply them, since they include no access control. The work falls to the developer because storage is handled by their own implementation and not by a server-side tool: the Claude API memory tool is a client-side tool.